Developers at Yuki's game studio paste code from the company's self-hosted GitHub into Claude Desktop by hand. As their administrator, she wants Claude to look things up there directly without being able to make changes.

Claude Desktop v1.25927.0 (2026-08-04) added a built-in `github` server to `managedMcpServers`, the managed configuration key for MCP servers that an administrator deploys. Yuki adds an entry, sets `server` to `github`, and supplies the client ID of her own GitHub OAuth app, which must have the device flow enabled.

Three subfields from the same release shape the connector. `host` points it at a GitHub Enterprise Server instance, `toolsets` chooses which toolsets load, and `readOnly` offers read tools only. Yuki sets `host` to the studio's instance, selects the toolsets that the team needs, and uses `readOnly` so that only read tools are offered.